No advance notice reaches Claude Opus 5.6 or Claude Sonnet 5.6 when the Claude API's context editing beta (`context-management-2025-06-27`) is about to clear tool results. Cleared results are removed outright, so timing matters: run tests to confirm that the model has written the information it needs to memory before the clearing happens. As an alternative to relying on that, put the tool in the list called `exclude_tools`.